"Confirm Event/State Handling" is the fourth check in the Zoom plugin's Meeting SDK Linux runbook, from Anthropic's knowledge-work-plugins repository. It gives three instructions. Meeting and session state changes should be correlated with participant identity and role. Reconnect and waiting-room transitions should be handled explicitly. Callback, promise and event handlers should be kept idempotent, meaning that running one again has no additional effect, so that duplicate actions are avoided.